# Worked example: a Below-tier fractions worksheet

Suppose a teacher asks Claude, using Anthropic's `k12-lesson-differentiation` skill, to tier a lesson that treats fractions as quantities. The skill's math reference would shape the Below (below grade level) worksheet as follows.

**What stays fixed.** Rule R6, "invisible modifications," keeps the story, context and core problem the same across the Below, At and Above tiers. Only worksheet scaffolds, teacher conferring supports and extension prompt depth may vary. The numbers match the other tiers by default. Claude may change them for Below only if the mathematical structure is fully preserved, so the fractions cannot become whole numbers.

**The visual model.** Fractions as quantities call for a number line. A part-whole or additive lesson would use a tape diagram or part-whole diagram, a multiplicative, ratio or rate lesson a double number line or ratio table, and an area or multiplication-structure lesson an area model or array.

**The fade (R7).** Problems rise in cognitive demand while embedded scaffolds, those printed on the problem, thin out:

1. Problem 1, Scaffolded: up to 2, for instance a number line and a sentence support.
2. Problem 2, Guided: up to 1.
3. Problem 3 onward, Independent: 0.
4. Exit ticket, Mastery check: 0–1.

**The missing number line.** Problem 3 says nothing about its absence. Notes like "(No organizer this time)" or "Try it without the diagram" are not allowed.

**The ending.** This worksheet, like those for At and Above, closes with one open-ended reflective prompt, such as "What strategy did you use and why?" It is stored as `shared.reflect_prompt` and must be named in each tier's Worksheet tasks line of the teacher plan, because a printed task the plan never mentions is a failure.